**Porting note: moving Claude Managed Agents vault code from Python to Java, PHP, C# or Go**

Field names are the first thing to change when vault code for Claude Managed Agents (beta) moves between SDK languages. A vault collects the third-party credentials of one end user, and the Python SDK creates one like this:

```python
vault = client.beta.vaults.create(
    display_name="Alice",
    metadata={"external_user_id": "usr_abc123"},
)
```

The same fields are spelled differently elsewhere:

| Python | Java | PHP | C# | Go |
|---|---|---|---|---|
| `display_name` | `displayName` | `displayName` | `DisplayName` | `DisplayName` |
| `secret_name` | `secretName` | `secretName` | `SecretName` | `SecretName` |
| `allowed_hosts` | `allowedHosts` | `allowedHosts` | `AllowedHosts` | `AllowedHosts` |
| `mcp_server_url` | `mcpServerUrl` | `mcpServerURL` | `McpServerUrl` | `MCPServerURL` |

The first three rows share a pattern, but the last has a separate spelling in every language, so a mechanical case conversion can get it wrong.

Two of these fields deserve extra care because credentials are keyed by them. MCP credentials (`mcp_oauth`, `static_bearer` and `wag`) are keyed by `mcp_server_url`, and the token is injected automatically at session runtime when the agent connects to a server at that address. Credentials of type `environment_variable` are keyed by `secret_name`, which is the name of the environment variable.

To check the port, inspect the create response, which is the complete vault record. It contains `"type": "vault"`, an `id` such as "vlt_01ABC...", the `display_name` and `metadata` you sent, the `created_at` and `updated_at` timestamps, and `archived_at`, which is `null` on a new vault. The `metadata` tag (`Metadata` in C# and Go) is optional and exists to tie the vault to your own user records.

The access rule is the same in every language. Any API key with access to the workspace can reference the vault when creating a session, and deleting the vault or credential revokes that access.